**The subagent entry with nothing of its own to intersect**

Most agents listed as subagents can bring their own domain lists, which are then enforced alongside those of the session's agent. One kind of entry in Claude Managed Agents (beta) brings none. Whatever `web_search` and `web_fetch` settings the session's agent has at present are the ones it follows, so it adds no further restriction to them. In the `predefined_agents` list of `subagents`, that entry is written as:

```json
{"type": "self"}
```